**Turning off the fallback beta mid-conversation**

*We're about to disable server-side fallback with a feature flag. Will open Claude API conversations carry on normally?*

Not those whose message history already contains a `fallback` content block, the kind of block that records a refusal and the model that took over. If the flag strips the `server-side-fallback` beta, the next request that replays such a history fails with a 400 `invalid_request_error`:

```text
messages.{i}.content.{j}: Input tag 'fallback' found using 'type' does not match any of the expected tags: {tags}
```

Without the beta, the API doesn't accept that block type. Design the flag so that these conversations keep sending the beta, such as `server-side-fallback-2026-07-01`, on every remaining request.